**Finding out why deliveries were switched off**

After the network team reorganized some hostnames, Kwame learns that Claude Platform has stopped sending data to his company's collector. He needs to know which team should fix it.

In Anthropic's Compliance API feed (`GET /v1/compliance/activities`), the activity `platform_telemetry_destination_auto_disabled` marks a telemetry destination (an endpoint registered to receive telemetry) that was disabled automatically. Its `trigger` field gives the reason:

- `"sustained_failure"`: deliveries failed for longer than Anthropic allows.
- `"invalid_address"`: deliveries failed that long, and the hostname does not resolve to a public address.
- `"redirect"`: the endpoint answered with an HTTP redirect.
- `"unspecified"`: the remaining possible value.

Kwame's entry shows `"redirect"`, so he looks at the rule that forwards the old address to the new one. Whatever the trigger, the destination receives no telemetry until an administrator enables it again.